`"xhigh"` joined the `effort` Literal on both `ClaudeAgentOptions` and `AgentDefinition` in version 0.1.74 of the Claude Agent SDK for Python. At that release it was described as a level specific to Opus 4.7. On other models, the setting fell back to `high` according to the same description.

```python
options = ClaudeAgentOptions(effort="xhigh")
```